Advisor tool setups gained a pairing rule with the November 9, 2026 launch of Claude Fable 5.2 and Claude Mythos 5.2. When either model served as the executor, the advisor had to be Claude Fable 5.2 (`claude-fable-5-2`) or Claude Mythos 5.2 (`claude-mythos-5-2`). Naming any other model as the advisor returned a 400 error. Anthropic listed this rule among the four changes from Claude Fable 5.1 that could break existing code.